**Q: Claude is testing glob behaviour from a claude-for-msft-365-install shell script with inline commands. Is there a catch to doing it that way?**

The catch is a shell mismatch. The plugin's `verify` skill warns that the Bash tool runs zsh, whereas the plugin's scripts begin with `#!/usr/bin/env bash`. A command typed inline is therefore interpreted by a different shell from the one the scripts use.

For bash-only behaviour, such as `shopt` and glob semantics (how filename patterns match), the skill says to test inside a `bash <<'EOF' … EOF` heredoc, not inline. A heredoc is a block of text fed to a command as input, so the lines between the markers are run by bash itself.